The operator service account is the identity that your app uses to call the Claude API's unlink endpoint, `POST /v1/user_profiles/{id}/unlink`, in Linked billing (part of the Claude Platform OAuth beta). That call also needs the beta header `user-profiles-search-2026-08-30`. The other back-end way to unlink a customer, the revocation request to `auth.claude.com`, works differently on both counts: it authenticates with your app's client authentication, such as a client assertion JWT, and it takes no beta header.